**Nightly job alerts when no session ever gets created**

*I figured `session.status_terminated` would tell me when my nightly Claude Managed Agents run flops at launch. Is that the one to use?*

That webhook reports sessions that terminate. A scheduled run that fails to start a session is covered by two other webhooks in Claude Managed Agents (beta):

- `deployment_run.failed`
- `deployment.paused`

Subscribe to both to catch scheduled runs that never get a session going. Note the different prefixes: the first begins with `deployment_run`, the second with `deployment`. Keep `session.status_terminated` for sessions that did start and then terminated, and verify the signature on every delivery your endpoint receives.